**Questions and answers: which credential does a Claude Compliance API task need?**

*We have an Admin API key. Is that enough?*
It is enough for the Activity Feed, the organization's record of activity events served at `GET /v1/compliance/activities`. A Compliance Access Key and an Admin API key can each fetch, filter, and page through that feed, as long as the key carries the `read:compliance_activities` scope.

*Can the Admin API key open a chat that appears in the feed?*
No. Reading chat content, files, and project attachments takes a Compliance Access Key with the relevant scope. The same key type is required to delete chats, files, and projects on demand. These content endpoints serve Claude Enterprise data only.

*What about Cowork or Claude Code transcripts?*
Listing the sessions that users run in Claude apps and agents, and retrieving their transcripts, also calls for a Compliance Access Key.

*Do we create the key first?*
Enabling the Compliance API for the organization comes before that. Once it is on, create the Compliance Access Key (choosing its scoped permissions) or the Admin API key. Claude Platform on AWS and Claude Models on Google Cloud (Anthropic managed) organizations are the exception: they don't create these keys and rely on platform credentials.

*Our platform team already calls an analytics API. Does that access carry over?*
Plan for separate access. The Claude Enterprise Analytics API and the Claude Code Analytics API form a family that is provisioned separately from the Compliance API, uses different keys, and answers different questions.